"Apply from a vendor's link" is the name of a separate procedure for requesting Enterprise Frontier Safeguards (EFS), which is in beta. It is meant for a company that a software vendor has asked to apply, and such a company follows it in place of the standard EFS application. The general rule for the program is that no company can turn EFS on unless Anthropic has approved it.